A legal operations lead evaluating tools for her department asks a pointed question: could this thing sign off on a clause or message the general counsel without a lawyer seeing it? The escalation-flagger skill in Anthropic's claude-for-legal commercial-legal plugin lists three things it does not do.

It approves nothing; its job is routing an issue to the right approver. It also doesn't decide between the options. The draft includes a recommendation among accepting, pushing back and walking, but the approver makes the choice. Finally, it doesn't send the escalation message. Claude drafts the text and shows it, and the lawyer sends it after reading. The skill's own instruction on that last point reads: "Do not send. Draft it, show it, let the lawyer send."